**The Financial Summary in the S&P Global equity research tear sheet**

S&P Global's partner-built plugin in the anthropics/financial-services repository contains a tear-sheet skill that produces a short company profile as a Word document from S&P Capital IQ data. Its equity research template, written for buy-side and sell-side analysts, presents historical results in a Financial Summary: one dense table covering three years, stated in $M, with columns headed by the company's actual fiscal year labels. Nine rows appear in order: Revenue, Revenue Growth %, Gross Margin %, EBITDA, EBITDA Margin %, Net Income, EPS (Diluted), Free Cash Flow and Net Debt.

Several of those rows are derived. The skill's instruction is to "compute derived metrics (growth %, margins) from raw data rather than querying separately." Its query plan pulls four fiscal years and displays three, using the earliest year only for the year-over-year growth calculation.

Capital structure stays out of the three-year grid. Appending it would leave empty cells in the prior-year columns, and the skill warns that such blanks look like missing data. A two-column sub-table for the latest fiscal year sits directly underneath, with no extra spacing:

| Metric | FY[latest] |
|---|---|
| Total Debt | $XXM |
| Cash & Equivalents | $XXM |
| Net Debt | $XXM |

The Corp Dev and IB/M&A tear sheets use this same capital structure format.

Typography keeps the table compact. The Financial Summary is set in 8pt text (size: 16) with a row height of 240 DXA, which is the tightest spacing of any template in the skill. The Valuation Snapshot and Consensus Estimates use slightly larger 8.5pt text and take the visual center of the page, since analysts scan them first.